# Review comments on an event handler for async tools

The handler under review consumes events from Claude Managed Agents sessions with async tools (beta, `managed-agents-2026-04-01`), where scripts started by the agent make the tool calls. It runs a self-hosted sandbox. Each comment quotes an assumption from the author's description.

**"Closed calls show up as `agent.tool_result`."** That holds only for built-in tools. The server closes a call by writing a result whose `is_error` is `true`, and the event is `agent.mcp_tool_result` for MCP tools and `user.custom_tool_result` for the agent's custom tools. Watch all three. The field is `isError` in Java and PHP and `IsError` in C# and Go.

**"If the thread goes `running` after our answer, the call accepted it."** An answer to a call that is already closed changes nothing about that call, yet the thread can still go `running` and return to idle. The status change proves nothing.

**"A closed call never executes."** In a self-hosted sandbox a worker can still run it, for example when it next claims the session. Don't depend on the close to block an action.

**"Every idle event with a refusal in `stop_details` increments the counter."** After a refusal, the `requires_action` idle event reports it even without a category or explanation, and later idle events can repeat it until the next model request. This counter overcounts.

**"We see every refusal."** Refusals appear only on idle events, so none is visible while a script works. If the agent reads a message first, no event reports it. When no script is open, the idle event can have `end_turn`, and `stop_details` includes the refusal only if it had a category or an explanation. Java and PHP call that field `stopDetails`, and C# and Go call it `StopDetails`.